**I definitely included a `tool_result`, yet the Claude API insists ids were found without results "immediately after". How can that be?**

That 400 `invalid_request_error`, which includes `` `tool_use` ids were found without `tool_result` blocks immediately after ``, has two causes when you answer a mixed `tool_use` response (client tool calls your code runs, plus a server tool call still waiting).

First, a result may be missing. Every client `tool_use` block needs its own `tool_result`, so if Claude made two client calls and you answered one, the request fails. Second, text or other content may sit ahead of the `tool_result` blocks in the user message. Count your results against the client calls, then confirm the message holds nothing else. The waiting server call gets no `tool_result` from you.